**Did IG Group just go straight to Claude without comparing it to other vendors?**

No. IG Group's Data and AI transformation team, which Olga Pirog leads, ran an experimentation program to assess possible generative AI use cases and technology partners. Multiple AI providers were tested during that evaluation, and Anthropic's case study says that Claude consistently outperformed the competitors. Pirog put it this way: "Claude could solve problems that other models could not." Her team was particularly impressed by two things, Claude's reasoning capabilities and how easy it was to use.